# Child spans of the `anthropic.messages.create` server span

`anthropic.messages.create` is the name of the OpenTelemetry server span that the Claude API emits for a Messages API request that creates a message. Beneath it, the API adds one `anthropic.model_request` span for each model request. It also adds a tool span for each use of a server tool or an MCP connector tool that the API runs. A web search run by the API, for example, appears as `anthropic.tool_use web_search`.